Pursuit, a plugin in the Claude marketplace for public sector sellers, opens its listing with a claim about government procurement. By the time a government RFP (request for proposals) is posted, Pursuit says, it is usually "wired for a vendor who has been in the room for months". In the company's view this pattern favors relationships over merit. The claim is Pursuit's own, and it carries the qualifier "usually", so it is not stated of every RFP.